A platform engineer named Tomasz is writing a wrapper that hands Claude Code a separate set of AWS credentials for Amazon Bedrock. He has two questions: what format the wrapper must print, and whether the shell commands Claude runs will switch to those credentials too.

Both answers come from how Claude Code treats `awsCredentialExport`, the setting that runs a command of yours and reads AWS credentials from its JSON output. Two formats are accepted: the shape that `aws sts` outputs, and the flat shape that `aws configure export-credentials` outputs. Tomasz's wrapper can print either one.

On the second question, Claude Code scopes the exported credentials to its own Bedrock client, the part that calls the model. The setting does not hide anything else on the machine: shell commands that Claude runs can still see Tomasz's ambient AWS credentials.